**Adaptive thinking lifts the rule on the final assistant turn**

Adaptive thinking, chosen in the Claude API by setting `thinking.type` to `"adaptive"`, lets the final assistant turn start with any kind of content block. Extended thinking, chosen with `"enabled"` and a `budget_tokens` value, is stricter: there the final assistant turn must start with a thinking block. On Claude Opus 4.6 and Claude Sonnet 4.6, which accept both modes, the rule in force follows the thinking type that the request sets.